Before upgrading his team's runtime, Node.js developer Owen needs to know how permissions changed between two versions, and he would rather not read through many pages by hand.

In Claude Code, the built-in `/deep-research` workflow investigates a question across many sources with background agents. Owen types the command followed by his question:

```text
/deep-research What changed in the Node.js permission model between v20 and v22?
```

Claude Code then asks whether to allow the workflow, and he selects **Yes** to continue. The exact prompt depends on his permission mode, so it may not match what a teammate in another mode sees. The run starts in the background, and a cited report appears in his session when it finishes.

The WebSearch tool has to be available for this command, and Pro users first turn on Dynamic workflows in `/config`.